`/design-sync` is a Claude Code command whose scope narrowed in version 2.1.349: it now publishes only to Design System artifacts. The reason given was that standalone Claude Design had closed. For the same reason, that release removed three related commands from Claude Code, namely `/design-login`, `/design consent` and `/design revoke`.